**Which organizations can read RBAC Roles through the Claude API?**

Only Claude Enterprise organizations can. An organization of any other kind has no access to the endpoints for role-based access control (RBAC) Roles, such as the one that fetches a role with `GET /v1/organizations/rbac_roles/{rbac_role_id}`. A developer planning an integration that reads roles should first confirm that the organization is a Claude Enterprise organization, because that is the condition for using the RBAC Roles API.